**`nominee_account_id` and `nominee_role`**

These two optional fields describe a proposed administrator on the `parent_organization_centralized_management_setup_updated` activity in the Claude Compliance API feed (`GET /v1/compliance/activities`). `nominee_account_id`, for example "user_01HX...", identifies the administrator who was added to or removed from the proposed administrators, or whose role changed; it applies to the actions `nominee_added`, `nominee_removed` and `nominee_role_changed`. `nominee_role` gives the role the administrator is proposed for, one of `admin`, `owner` or `unspecified`, and applies to `nominee_added` and `nominee_role_changed`.